**Q: We're on Claude Platform on AWS and are about to attach our own KMS key to a Workspace. Is there a separate validation value that we need in the key policy?**

Not on that platform. According to the Anthropic Terraform provider's documentation for the `anthropic_workspaces` data source, the required key configuration in the CMEK (customer-managed encryption key) integration guide includes a separate value used during key validation, unless the organization is on Claude Platform on AWS. There, your organization's own key is validated against the Workspace's own `compartment_id`, the identifier of its encryption compartment, at the moment the key is attached. If your key policy uses the compartment condition, add that `compartment_id` value to it before attaching the key.